A level designer who works in Blueprint nodes shares a training simulator project with a programmer who writes C++. The programmer has called a Zoom meeting method from code, and the designer wants to know whether she can reach the same method from her side.

The place to check is Zoom's API reference for the Meeting SDK for Unreal. According to the Unreal Reference Map, a file in the Zoom plugin for Claude in Anthropic's knowledge-work-plugins repository, that reference lists many wrapper interfaces and controllers and explicitly documents method availability across the C++ and Blueprint wrappers. The wrappers are the Unreal-side layers over the base Meeting SDK.

She opens https://marketplacefront.zoom.us/sdk/meeting/unreal/MSDKUnrealSDKreferencedocs.html, finds the interface or controller that holds the method, and reads whether it is available in the Blueprint wrapper, the C++ wrapper or both.